A web engineer at a regional news publisher suspects that the automated visitors sent by AI companies never get to large parts of the archive. He wants to see which pages they reach before he changes anything on the site.

Botify MCP, a plugin in the Claude marketplace on claude.com, addresses this question. Its listing says that users can check which pages AI bots reach, and it names three kinds of data for doing so: the user's crawler, log files and Google Search Console data. In the listing's words: "Check which pages AI bots reach with your crawler, log files, and Google Search Console data".

Because the plugin brings a user's Botify search data into Claude, the engineer can take up the question there. He starts from https://claude.com/marketplace/plugins/botify-mcp and follows "Add to Claude", which opens in a new tab.